**Can I read Managed Agents usage without watching events?**

*New to this. My reporting job runs after the fact and doesn't hold a stream open. Where else do the usage numbers live, and can I see what each thread cost?*

You can get them from the session object. In Claude Managed Agents, the cumulative totals that the `session.usage` event reports also live on the session's `usage` field, so a job that never opens a stream can read them there.

For a breakdown, look at the threads. Each thread has its own `usage`, which carries a per-thread `list_cost` and per-thread `active_seconds`. Those values show how individual threads compare. They do not add up to the session total, though, so report the session's `usage` as the authoritative overall figure.